**Q: Does the National Domestic Workers Alliance have formal principles on AI? What do they say?**

A: It does. The National Domestic Workers Alliance (NDWA) ratified a set of core AI principles at its national assembly, as Chief Strategy and Impact Officer Alistair Stephenson explained to Anthropic. Under these principles, AI must enhance the quality of work and not degrade it, and human-centered care has to stay at the heart of everything. AI must also protect worker privacy, be opt-in, and be worker-governed. Stephenson said the principles emerged from a process of research, worker organizing, and governance. NDWA is the organization behind Ask Aya, a Claude-based support tool for nannies, house cleaners, and home care workers.